A research manager at a consultancy learns that only client-facing staff will get Claude through the company login. Several of his back-office analysts have months of useful chats in accounts they opened themselves with work email addresses, and they expect to carry on as before.

If single sign-on (SSO) will be enforced, they need a warning first. Anthropic recommends advising employees who won't be added to the SSO application to save or export their conversation history. Once "Require SSO for Claude" is enabled, their existing Free, Pro, Team, Max or Ultra accounts on the verified domain become inaccessible. The accounts aren't deleted, but these users can't log in via SSO. The manager should have his analysts save or export their conversations before the change, while "Continue with email" still lets them in.